# Tag Mode and Agent Mode Compared

Claude Code Action (GitHub repository anthropics/claude-code-action) brings Claude Code to GitHub pull requests and issues. It has two execution modes, Interactive Mode (tag mode) and Automation Mode (agent mode). Both are documented among the project's experimental features, which are considered unstable, are unsupported for production use, and can change or be removed at any time.

**What starts each mode.** Tag mode activates only when the workflow supplies no explicit `prompt` input. Under that condition it reacts to a comment that mentions `@claude`, an issue assigned to the claude user, or a label being applied. Agent mode turns on automatically once a `prompt` input is provided, and any GitHub event can then trigger it.

**The role of the mention.** An @claude mention is one of the signals that tag mode detects. Agent mode has no need of one, because it executes directly.

**What each mode offers.** In tag mode the action creates tracking comments that contain progress checkboxes, and it has full implementation capabilities. Agent mode offers direct execution and is streamlined for automation.

**Intended work.** Interactive code assistance, Q&A and implementation requests belong to tag mode. Automated PR reviews, scheduled tasks and workflow automation belong to agent mode.

**The documented examples.** The tag-mode example step passes only `anthropic_api_key`. The agent-mode example passes `anthropic_api_key` together with a `prompt` that reads "Check for outdated dependencies and create an issue if any are found."